Part of a platform's prompt and instruction text is visible to a customer's team when that customer holds their own bucket under Enterprise Frontier Safeguards (EFS). The encrypted copy in the bucket is unreadable to them, but two other kinds of content are open to the team. One is Safety Cases, which the team reviews. The other is readable copies of prompts and responses, called Transcripts.